**Decision guide: which context does use-case-triage apply?**

The use-case-triage skill in the ai-governance-legal plugin (Anthropic's claude-for-legal repository) tells Claude to settle several questions about context. The starting point is always the practice profile at `~/.claude/plugins/config/claude-for-legal/ai-governance-legal/CLAUDE.md`. Its use case registry and red lines are authoritative, because generic AI ethics reasoning cannot stand in for what the company has actually decided.

**Is the registry populated?** If it is not, Claude is to stop and direct the user to setup.

**Does the profile still contain `[PLACEHOLDER]`?** Then Claude is to present two options. One is `/ai-governance-legal:cold-start-interview`, described as a 2-minute way to configure the profile. The other is for the user to say "provisional", which triages against generic defaults and marks every output `[PROVISIONAL — configure your profile for tailored output]`.

**Are matter workspaces enabled?** The `## Matter workspaces` section of the profile decides this.

- When `Enabled` is `✗`, the default for in-house users, practice-level context applies.
- When workspaces are enabled but no matter is active, Claude asks the user to run `/ai-governance-legal:matter-workspace switch <slug>` or say `practice-level`.
- When a matter is active, Claude loads its `matter.md` for context and overrides, and writes outputs to `~/.claude/plugins/config/claude-for-legal/ai-governance-legal/matters/<matter-slug>/`.

**Can another matter's files be read?** The skill says never, unless `Cross-matter context` is `on`.

**Does the deployment reach a jurisdiction outside the configured footprint?** The footprint is the regulatory scope set in the profile. AI rules differ materially between jurisdictions, the skill notes, so a use case that is APPROVED in one footprint may be CONDITIONAL or prohibited in another. Claude is told to surface the gap and re-triage rather than extend by analogy.